**Timeline of a Step 4 run in the clinical-trial-protocol skill**

This sequence follows the operations and statistics subskill of the clinical-trial-protocol skill, published in Anthropic's anthropics/life-sciences repository.

**At the start.** Prerequisites are verified. An error appears if `step_3_status` shows Step 3 as not completed. Another appears if `waypoints/02_protocol_foundation.md` (Phase 2 output) or `waypoints/03_protocol_intervention.md` (Phase 3 output) is missing, with a request to finish those phases first.

**During the sample size calculation.** The user takes part here, because the calculation is interactive and requires user input.

**While writing.** Only Sections 8-11 are generated, which keeps the output within token limits.

**Once the sections are written.** The file `waypoints/intervention_metadata.json` is updated. Its `completed_steps` array gains "04-protocol-operations", and `protocol_status` becomes "sections_complete".

**At the close.** A concise summary is displayed. It states the intervention name, protocol version and date, whether Step 4 is complete, which sections were generated, and the operations file with its size. It also carries the sample size results, a DRAFT disclaimer and next steps. The skill's example reports the primary endpoint, sample size per arm, total enrollment target, power and alpha.

**Afterward.** The example summary hands five tasks to the user: concatenate all sections in Step 5, review the complete protocol, have a biostatistician validate the sample size calculation, submit to FDA for a Pre-Submission meeting where applicable, and submit to the Institutional Review Board (IRB) for approval.